**Send to Claude** is a checkbox in the comment threads of a Claude Code artifact, a live web page published from a session to claude.ai. Posting a comment with the checkbox selected activates the thread. Mentioning `@claude` in a comment has the same effect. Not everyone can do this: sending a comment to Claude is limited to people who can edit the artifact. Having Claude read and reply to artifact comments requires Claude Code v2.1.221 or later.